The `anthropic_workspace` resource belongs to Claude Platform, not to Slack. In the `anthropics/anthropic` Terraform provider it manages a Claude Platform workspace and is unrelated to Claude Tag. For the Claude Tag settings of a Slack workspace, use `anthropic_beta_claude_tag_slack_workspace`, which relies on the beta Claude Tag API that is available to Claude Enterprise organizations only.